Hiro, a data analyst, installed Git for Windows so that Claude Code on his native Windows setup could run Bash commands. Git Bash, the shell that Git for Windows provides, opens fine when he launches it himself, yet Claude Code can't find it.

The fix is to tell Claude Code where the shell lives. The `CLAUDE_CODE_GIT_BASH_PATH` variable holds the path to Git Bash, and it goes under the `env` key of Claude Code's `settings.json` file:

```json
{
  "env": {
    "CLAUDE_CODE_GIT_BASH_PATH": "C:\\Program Files\\Git\\bin\\bash.exe"
  }
}
```

The value names the `bash.exe` file itself, with each backslash doubled in the JSON. Claude Code uses Git Bash for its Bash tool, and this setting is only for the case where Claude Code can't find it.